**Output style or CLAUDE.md?**

*Q: I use Claude Code mostly for drafting prose, and I want to drop the software engineering framing. Would instructions in CLAUDE.md do that, or is there something better?*

A: A custom output style is the better tool. An output style is a configuration that changes the instructions Claude Code gives Claude, in order to set response behavior, tone, or format. CLAUDE.md, the file of persistent instructions you write, works differently: it adds project context alongside Claude Code's default instructions, which stay in place. A custom output style contributes its own instructions and can leave out the default software engineering ones. Keep facts about your project in CLAUDE.md, and use an output style to change how Claude responds.